Pulling structured data out of unstructured text and automating simple tasks through APIs are two jobs Anthropic named, in its March 13, 2025 announcement about Claude 3.7 Sonnet, that developers can accomplish by giving Claude custom tools of their own. The developer supplies external client-side tools and functions, and Claude interacts with them to perform the work. Anthropic refers to this capability as tool use.